Files written by the agent to `/mnt/session/outputs/` become available through the Files API in Claude Managed Agents (beta). They are scoped to the session that produced them, and a developer can list and download them. This Python example uses the session ID as `scope_id`, a filter that requires the `managed-agents-2026-04-01` beta header:

```python
files = client.beta.files.list(
    scope_id="sesn_abc123",
    betas=["managed-agents-2026-04-01"],
)
content = client.files.download(files.data[0].id)
content.write_to_file("output.txt")
```

If an expected file is missing, list again after a short delay. Sessions on Amazon Bedrock get files without the Files API.